When Google Analytics 4 events are duplicated or renamed, or when registered custom dimensions and key-event definitions have changed, the Claude plugin GA4 Skills by Automations.app has a skill for diagnosing it. Using sanitized event-level aggregates together with change evidence, that diagnosis is handled by `ga4-event-definition-drift`.